A 47% rise in pull requests handled by the average engineer and a 25% drop in change lead time are the headline results in Anthropic's Claude Code case study of the healthcare company Doctolib. Both numbers cover the same window, January to September 2026. The first is a per-engineer average, and the second was reported for Doctolib engineering as a whole.